**I've heard a small seller in Thailand and a big chain in Indonesia are supposed to get equally good advice from Grab's AI assistant, each in their own language. True?**

That matches the example in Anthropic's Grab case study. It says a small vendor in Bangkok receives the same quality of advice from the Merchant AI Assistant as a large restaurant chain in Jakarta, and both get it in their preferred language. The Assistant is Grab's Claude-powered advisor for merchant partners, and the case study presents its deployment across diverse regional markets as a showcase of Claude's multilingual capabilities.